**Q:** My shell command has a cleanup step that deletes its temp files on exit. Will it run if the agent ends the script early? Claude Managed Agents, cloud environment, async tools.

**A:** No. When the agent ends a script in a cloud environment with async tools (beta, header `managed-agents-2026-04-01`), the server also ends the script's running command, along with the background processes that this command started. The command can't clean up, so it can leave locks or partly written files behind.

The same thing occurs when the server ends a script at the memory limit, which is the cap on the memory that a thread's open scripts use together.